**Annotated script: one-time provisioning for Claude Managed Agents in Python**

When resources must be provisioned programmatically, the create calls belong in a setup script that runs apart from request handling. This one prints two IDs for the application to keep.

```python
import anthropic

client = anthropic.Anthropic()

environment = client.beta.environments.create(          # (A)
    name="my-dev-env",
    config={
        "type": "cloud",
        "networking": {"type": "limited", "allow_package_managers": True, "allow_mcp_servers": True},
    },
)

agent = client.beta.agents.create(                      # (B)
    name="Coding Assistant",
    model="claude-opus-5-6",
    tools=[
        {
            "type": "agent_toolset_20260401",
            "default_config": {"enabled": True, "permission_policy": {"type": "auto"}},  # (C)
            "configs": [
                {"name": "web_fetch", "enabled": False},
                {"name": "web_search", "enabled": False},
            ],
        },
    ],
)

print(environment.id, agent.id)                         # (D)
```

**(A)** The environment has type `cloud`. Its networking type is `limited`, and two flags allow package managers and MCP servers. The returned `environment.id` takes the form `env_...`.

**(B)** The agent is minimal: a name, the model `claude-opus-5-6`, and a single entry in `tools`. That entry is the built-in toolset, enabled through `default_config`, with `web_fetch` and `web_search` turned off in `configs`.

**(C)** This line places a duty on code outside the script. Under the `auto` permission policy a tool call may pause until it is approved, and the application's event-stream loop supplies the answer. If the run has no one watching it, that answer should be `deny`. A loop that sends `allow` for each paused call is never acceptable.

**(D)** The agent persists after the script exits. The application saves its ID and hands it to every later `sessions.create` call, so `agents.create` stays out of the request path.